**Worked example: checking a model lineup against the two Amazon Bedrock routes**

A team wants interleaved thinking, Claude's reasoning between tool calls, for three Messages API agents. They use Claude Opus 5.6, Claude Mythos 5 and Claude Opus 4.5, and the team must decide where each can run.

*Step 1: write down what each route makes available.* Amazon Bedrock supports Claude Opus 5.5, 5, 4.8 and 4.7, Claude Sonnet 5.5 and 5, Claude Haiku 5.5, Claude Fable 5.1 and 5, and Claude Mythos 5.1 and 5. Its single beta entry is Claude Haiku 4.5.

Amazon Bedrock (bedrock-runtime) supports Claude Opus 5.6, 5.5, 5, 4.8, 4.7 and 4.6, Claude Sonnet 5.6, 5.5, 5 and 4.6, Claude Haiku 5.5, Claude Fable 5.2, 5.1 and 5, and Claude Mythos 5.2 and 5.1. Its beta entries are Claude Opus 4.5 and Claude Haiku 4.5.

*Step 2: place each agent.* Claude Opus 5.6 appears for bedrock-runtime only. Claude Mythos 5 is the reverse case, present for Amazon Bedrock and absent for bedrock-runtime. Claude Opus 4.5 fits bedrock-runtime, in beta.

*Step 3: handle the beta case.* The models with Available status get interleaving as part of adaptive thinking, and the Messages API enables it by default. Claude Opus 4.5 and Claude Haiku 4.5 have a single way to interleave, which combines extended thinking with the beta header `interleaved-thinking-2025-05-14`. Extended thinking is deprecated, so the Opus 4.5 agent depends on both a deprecated mode and a beta.

*Result.* Neither route covers all three agents with their current models.